**What comes back when I retrieve a plugin marketplace? I'm planning a parser and want the field names.**

The Get Plugin Marketplace endpoint (`GET /v1/organizations/plugin_marketplaces/{marketplace_id}`), part of the Claude API's Plugins API for Claude Enterprise organizations, returns a `BetaPluginMarketplace` object. Anthropic's example 200 response contains ten top-level fields:

- `id`
- `created_at`
- `default_installation_preference`
- `last_sync_ended_at`
- `last_sync_read_sha`
- `name`
- `owner`
- `source`
- `sync_status`
- `type`

In that example, `owner` is a nested object holding its own `type` field, and the other nine values are strings. The two timestamps, `created_at` and `last_sync_ended_at`, look like `2026-03-14T09:26:53.589793Z`.